**Worked example: a provisioning job for new customers (Python SDK)**

A reseller runs a job whenever a company signs up for API access. The job creates the company's user profile, the record that attributes Claude API requests to that end customer.

**Step 1: pick the identity.** The job runs as a service account with the developer role in one workspace. That is sufficient, because a service account can hold developer or admin in either the organization or the workspace. An engineer who runs the job under a personal credential needs an organization role instead: developer, admin, owner, or primary owner.

**Step 2: create the profile.** The `passthrough` access type is for a company that buys API access from you.

```python
client = anthropic.Anthropic()

profile = client.user_profiles.create(
    access_type="passthrough",
    external_user_details={"reference_id": "cust-8f2a1c", "country": "US"},
)

print(profile.id)
```

**Step 3: handle a slow call.** One run times out, and the team later finds two profiles for `cust-8f2a1c`. The SDK can retry a request that times out, so a single call can create two. The job stores `profile.id` from the response and sends only that ID. The other profile is harmless, and the team deletes it.

**Step 4: consider attaching.** The team could set `user_profile_id` in Create Workspace or Update Workspace to attach the profile to a workspace for this customer. The API would then reject any inference request through the workspace that lacked this ID or carried another. Deleting an attached profile requires archiving the workspace first, which can't be undone, so the team takes care to attach the stored ID and not the duplicate.